**Q: Before I build any list, I just want to understand a single target whose name I already have. Which part of the Grasp plugin for Claude handles that?**

That job belongs to the `company-lookup` skill of the Grasp plugin, a deal-work plugin in the Claude marketplace. The skill is meant for cases where the current task is to resolve, validate or analyze one specific company in Grasp. Its description gives the example of understanding a named target, buyer, reference company or sample company ahead of later work such as a list, buyer or transaction task. The defining condition is that exactly one company is in question. If you instead wanted a long list of many companies, the plugin's `creating-tables` skill is the one described for that purpose.